`base_db` is the baseline index in the Claude Cookbook's Contextual Retrieval guide (September 2024). The Python code reads the pre-chunked dataset from `data/codebase_chunks.json` with `json.load`, creates an instance of `VectorDB` (the guide's in-memory vector database class), and calls `load_data`. The run processes 737 chunks.

```python
with open("data/codebase_chunks.json") as f:
    transformed_dataset = json.load(f)

base_db = VectorDB("base_db")
base_db.load_data(transformed_dataset)
```